Premium pricing bought significantly faster output token generation on Claude Opus 4.7 starting May 12, 2026. The price, the rate limits, and the waitlist access all mirrored what applied to the Claude Opus 4.6 version of the feature. A request opted in by combining three things: `model: "claude-opus-4-7"`, `speed: "fast"`, and the beta header `fast-mode-2026-02-01`. The feature, then a research preview, was fast mode.